An enterprise pull-request reviewer on Claude Opus 4.8 misses subtle bugs in large changes. Its owner wants deeper reasoning at no extra cost, and notes that the tool's 700-token instruction block has never been cached.

Claude Opus 5 targets complex agentic coding and enterprise work and is a drop-in upgrade from Claude Opus 4.8. Pricing stays at $5/$25 per million tokens, half the cost of Claude Fable 5.1, although the Fable models remain the highest-capability tier.

The prompt-cache minimum on Claude Opus 5 is 512 tokens, down from 1024 on Claude Opus 4.8, so a 700-token block now clears the bar. The context window is 1M tokens, both default and maximum, and max output is 128K. Fast mode is available on the Claude API only. Claude Opus 5 also has its own rate-limit bucket, separate from the combined Opus 4.x pool.